**If a user goes through my app's Zoom authorization a second time, their earlier tokens die, don't they? What else cuts off access?**

They do. The Zoom plugin's token-lifecycle guide (anthropics/knowledge-work-plugins) lists four cases under token revocation:

1. The user re-authorizes your app. All previous tokens for that user become invalid and new tokens are issued.
2. The user removes your app. All of that user's tokens become invalid, and the user must re-authorize to grant access again.
3. Your app calls `https://zoom.us/oauth/revoke`. Tokens become invalid immediately.
4. The refresh token expires, after a lifetime that varies. Refreshing is no longer possible and the user must re-authorize.